The DeepL plugin for Claude, which translates text and documents across 100+ languages, lists 14 tools on its Claude marketplace page. In alphabetical order they are `correct-text`, `download-document`, `get-custom-instruction`, `get-document-status`, `get-glossary-dictionary-entries`, `get-glossary-info`, `get-source-languages`, `get-style-rule`, `get-target-languages`, `list-glossaries`, `list-style-rules`, `rephrase-text`, `translate-text`, and `upload-document`.